**Odd day: I can't archive a session in Claude Code's picker, I can't turn on push notifications to my phone, and the effort shortcuts don't respond. One cause or three?**

Likely one. All three depend on feature flags that Claude Code fetches from Anthropic, and variables such as `DISABLE_TELEMETRY` can turn that fetch off. In a session without it, you can't:

- archive a session from the session picker
- enable mobile push notifications in `/config`
- use the effort level keyboard shortcuts with a Claude subscription or Anthropic API key
- have `claude --cloud` upload your local repository
- use computer use from the CLI
- save an auto-compact window for cloud sessions from the terminal or VS Code
- turn on the You should know mod
- use channels